Nonprofit teams that use Claude through chat and want to see what comes next can watch an Anthropic webinar on that subject. The session covers three steps beyond chat, which are Projects, Skills and Connectors, and demonstrates them on real nonprofit workflows. Originally run live in a hands-on format, it is now offered on demand under the title "Claude for Nonprofits: Moving Your Workflow Beyond Chat".